A landscaping company owner has one big sale in HubSpot that nobody has touched in weeks, and she wants to see how an AI helper would check it before she lets it near her records. Anthropic's Small Business plugin, in the GitHub repository anthropics/knowledge-work-plugins, includes a skill called crm-autopilot. Its reference example, "clean up a stale deal," is a made-up scenario showing the skill's cleanup path: the user asks for an audit of one specific deal, and the skill surfaces findings and waits for approval. The request in the example is "Clean up the Acme Q2 Expansion deal."

She can install the plugin in Cowork from claude.com/plugins, or in Claude Code:

```bash
claude plugin marketplace add anthropics/knowledge-work-plugins
claude plugin install small-business@knowledge-work-plugins
```